**Keeping local history after the third-party configuration changes**

When a computer moves to a new third-party configuration, the chats, tasks, and Code sessions saved under the old one can show up in your history automatically. Claude Desktop on 3P calls this the automatic import of earlier third-party sessions. An administrator has to enable it unless the organization is managed from the Enterprise Admin Console. In console-managed organizations, the inference provider determines whether it starts out enabled, and the administrator may switch that default either way.